After a 429 Too Many Requests or another retryable failure, a Rust program using the Anthropic Rust SDK doesn't need its own delay code for the SDK's automatic retries. The beta library pauses between Claude API attempts by itself. Its fallback is a short exponential backoff, used when the response names no waiting time. A response that does name one does so in the `retry-after` header, and the SDK waits for that long.